**Q: Did Anthropic's Message Batches API ever leave beta? And what happened on the cloud platforms?**

It did. Anthropic announced the Message Batches API, which processes large groups of Claude queries asynchronously at lower cost, as a public beta on October 8, 2024. In an update dated December 17, 2024, Anthropic said the API was Generally Available on the Anthropic API. The same update covered the two cloud platforms: customers using Claude in Amazon Bedrock could use batch inference, and batch predictions were available in preview on Google Cloud's Vertex AI. As of that date, then, the Vertex AI offering was a preview, while the Anthropic API version was generally available.